**Q: How does session status affect `user.define_outcome` with async tools?**

In Claude Managed Agents (beta), the event that defines an outcome is handled differently depending on the status of a session with async tools:

| Session status | What happens to `user.define_outcome` |
| --- | --- |
| `running` | It waits until the turn ends. |
| `requires_action` | It gets a 400 error. |

The outcome evaluation itself follows the same timing as the first row: it waits for the end of the turn. If you send the event during `running` and nothing seems to happen, it is being held rather than dropped. At `requires_action` nothing is held for later, so your client has to handle the 400 and send the event at another time.